A podcast producer finds several short, cryptic names beginning with an underscore stored under claude.ai in his browser. One of them expires two years out, and he wants to know whose they are.

Names of this kind appear among Anthropic's marketing cookies, which are not necessary to deliver its Services. On anthropic.com and claude.ai, three social platforms have third-party cookies for targeted marketing:

- Facebook: `_fbc` lasts 2 years and `_fbp` lasts 90 days.
- Reddit: `_rdt_uuid` and `_rdt_cid` last 1 year each.
- TikTok: `_ttclid` lasts 90 days.

The two-year entry in this group is Facebook's `_fbc`. If he wants to control how and when his personal data is shared or used, he can click "Settings > Help > Your privacy choices" in the overflow menu of claude.ai, or enable global privacy controls in his browser.